`project_id` is the path parameter of List project collaborators in the Claude Compliance API (`GET /v1/compliance/apps/projects/{project_id}/collaborators`). It is a string that selects the project whose collaborators are returned. The value is the project ID in the form that the list endpoint returns it, such as `claude_proj_abc123`, which gives this path:

```
/v1/compliance/apps/projects/claude_proj_abc123/collaborators
```